A platform engineer at a logistics firm is writing a JSON configuration for Claude Desktop. He wants to name the deployment, turn on attribution to end users, and choose where artifact previews load from, but he cannot tell which section those settings nest under.

They nest under none. Claude Desktop v1.24012.0 (2026-07-21) added the MDM keys `enduserAttribution` (boolean, end-user attribution) and `userContentRendererUrl` (string, the artifact preview iframe origin). That release's JSON placed both at the top level, beside two display strings:

```json
{
  "deploymentDisplayName": "Freight Desk Assistant",
  "deploymentDisplaySubtitle": "Operations",
  "enduserAttribution": true,
  "userContentRendererUrl": "https://previews.example.com"
}
```

The spelling changed later: v1.25927.0 (2026-08-04) renamed the key to `endUserAttribution`, still accepting the old name but recording a configuration warning. That release also let a bootstrap server deliver `userContentRendererUrl` and let MDM or a local file set the two display strings.